Marisol runs a small catering business and asked Claude to check her order history on a supplier's website. The site stopped at a login screen, and she wondered whether she could step in, sign in herself, and let Claude continue.

The cloud browser in Claude allows this. It is a browser that runs on Anthropic's servers, and it is in beta, rolling out gradually on Pro, Max, and Ultra plans on web, desktop, and mobile. Marisol can open it from its card in her chat, select "Take control," sign in, and select "Hand back to Claude." Two consequences matter: Claude can see what she enters, and once she has signed in, Claude stays signed in to the supplier's site in that chat and can act as her unless she signs out before handing back.